"Can I just drop the token into an environment variable so the agent can reach our ticketing system?" a backend developer asks while adopting the openshell-policy reference from anthropics/claude-quickstarts.

Its architecture document says no: do not put secrets in a sandbox's environment or files. NVIDIA OpenShell 0.1.2 can inject credentials at egress, but the reference has not wired that up. Two pieces are missing. The dispatcher does not attach a provider per sandbox from your secret store, which would let agents see placeholders only. And ceilings, the signed files that state the most network access a kind of agent may hold, do not say which credentials may bind to which hosts, so bindings do not fall under the proof.

Whether `openshell-prover` models `credential_binding` is still to be checked. Until then, treat any rule that sets it as unproved.